`ant auth print-credentials`, the `ant` CLI command used to pass your sign-in token to cURL for Claude API requests, handles renewal each time it runs. If the access token has expired or is about to, the command renews it first. When it warns that it couldn't renew the token, sign in again:

```bash
ant auth login
```